**The Claude Platform prompt caching documentation**

The prompt caching documentation, found at platform.claude.com/docs/en/build-with-claude/prompt-caching, handles three topics: setup, cache lifetimes and diagnostics. It is the reference for the feature that caches repeated context on the Claude Platform and lowers spend without affecting quality. Anthropic's guide to optimizing for cost and intelligence points readers to it as a next step, describing prompt caching as the largest free win among the levers that guide measures.